**Parallel API calls for summarizing large legal collections**

Parallel API calls to Claude help a large collection of legal documents get summarized in a reasonable timeframe. Generating a summary of a long document with a large number of tokens might take up to a minute, so sending several requests at the same time is worth considering when many documents are waiting. The maximum number of Claude API calls that can be performed in parallel is determined by Anthropic's rate limits, which developers should consult when deploying.